**What does /performance-report output?**

`/performance-report` is a skill that ships with the Marketing plugin for Claude Cowork. It builds a marketing performance report containing key metrics, trend analysis, wins and misses, and prioritized recommendations. You don't have to design the comparison yourself: this skill and the plugin's other performance-reporting skills come already structured to compare spend, reach and conversion across platforms and to write the readout. That makes it a fitting starting point for an ad performance recap that spans several platforms. If an admin manages plugins for you, the Marketing plugin may not be available yet, and an ad recap can be run from a plain prompt without it.